**Option C, "Respond firmly (reject)," in the ip-legal cease-desist skill**

"Respond firmly (reject)" is option C in the cease-desist skill of Anthropic's ip-legal plugin for an incoming cease-and-desist letter. The skill says it fits when the sender's claim is weak, overbroad or factually wrong. It locks in a position, and if the claim is in fact colorable, the response becomes an exhibit. The next step is drafting a response letter, which can be run through send mode reframed as a response:

```
/ip-legal:cease-desist --send
```